Gustavo is building a hands-free helper for bakers whose fingers are covered in dough. He has a spoken clip sitting in an in-memory buffer and needs words that he can send to Claude.

The Claude Cookbook's ElevenLabs voice assistant notebook gets those words from ElevenLabs speech-to-text with the `scribe_v1` model. In this Python code, `audio_data` is the `io.BytesIO()` buffer that holds the audio, and `elevenlabs_client` is an `elevenlabs.ElevenLabs` client. The notebook first rewinds the buffer to its start, then converts it:

```python
audio_data.seek(0)
transcription = elevenlabs_client.speech_to_text.convert(file=audio_data, model_id="scribe_v1")
print(transcription.text)
```

The recognized words are in `transcription.text`, which becomes the user message for Claude. In the notebook's sample run, transcribing the greeting "Hello, Claude." took 0.54 seconds; that figure comes from one run on one short clip.